# Glossary: diffs, gaps, drift and comment periods in Claude for Legal

The `regulatory-legal` and `ai-governance-legal` plugins in Anthropic's Claude for Legal repository share some vocabulary. The entries below tie each word to the agents that use it.

**Diff.** A diff is a comparison that shows differences, and each plugin has an agent that diffs regulation against the user's own position. Policy Diff (`/regulatory-legal:policy-diff`) sets a specific regulatory change against the indexed policy library. The AI Reg Gap Checker (`/ai-governance-legal:reg-gap-analysis`) sets a new AI regulation against the current governance posture. They differ in both input and baseline.

**Open gap.** In `regulatory-legal`, an open gap is one that has been flagged and is not yet closed. Gap Tracker, run with `/regulatory-legal:gaps`, keeps track of them.

**AI-policy drift.** This is what the AI Policy Monitor (`/ai-governance-legal:policy-monitor`) looks for. It does so by sweeping three kinds of saved work: AIAs, triage results and vendor reviews.

**AIA.** The abbreviation stands for AI impact assessment, one of the saved items that the AI Policy Monitor sweeps.

**NPRM comment period.** An NPRM is a notice of proposed rulemaking. The NPRM Comment Tracker in `regulatory-legal` does three things with open comment periods: it reviews them, logs decisions and tracks deadlines. Its command is `/regulatory-legal:comments`.

**Draft.** This is the status of every output named above. Anthropic describes the plugins as tools that help lawyers analyze issues, and says that they make attorney review faster without replacing it.